# Questions and answers: adding a bearer secret reference on claude.ai

A secret reference lets the self-hosted Agent Proxy keep a credential's value while claude.ai holds only a pointer to an entry in the proxy's secrets file. These answers cover the claude.ai side for a bearer token sent to `api.example.com`.

**Where is the form?**
Open **Organization settings > Claude Tag** and pick a bundle that applies to your runners' sessions. In **What's in it**, click **Add**, then **Connector**, then **Custom connector**.

**Which settings matter first?**
Choose **Bearer** as the **Credential type**, and confirm that **Use secret references from your self-hosted agent proxy** is selected. You then enter the entry's id, such as `example-api-token`, in the **Secret reference** column.

**The checkbox isn't there. Can I enter `secret:example-api-token` as the value?**
No. The value field saves your text as the secret itself, so no reference would be made. Verify that an Agent Proxy key exists, and have a person with permission to manage the whole organization save the credential.

**Should the stored value be the bare token?**
It should be the complete header value. Write `Bearer ` ahead of the token when you store it on the proxy's side:

```bash
printf 'Bearer %s' "$TOKEN"
```

**Where can the token be sent?**
Only to hosts in the entry's `allowed_hosts`. Given the VM entry below, the proxy attaches the value to requests for `api.example.com` and refuses any other request that needs it:

```yaml
example-api-token:
  material: file:/etc/agent-proxy/secrets/example-api-token
  allowed_hosts: [api.example.com]
```

The host must also appear in the connector form's **Allowed websites** field.